On December 18, 2026, a changelog entry from Anthropic introduced a beta feature for organizations that run Claude Code on self-hosted runners. The entry described a way for those sessions to reach internal APIs and tools while the organization's service credentials are not given to them. The feature announced that day as available in beta was the self-hosted Agent Proxy for Claude Code.